**The `attribution` setting in Claude Code**

`attribution` is a setting in Claude Code, Anthropic's agentic coding tool, that customizes the bylines placed on commits and pull requests (PRs). It arrived in version 2.0.62 and deprecated the earlier `includeCoAuthoredBy` setting. The 2.0.62 release made one other change, to multiple-choice questions: it added a "(Recommended)" indicator for the recommended option and moved that option to the top of the list.